# Review notes on a rollout plan for Claude Desktop with Bedrock Mantle

A team drafted a plan for Claude Desktop on 3P (third-party inference) with Amazon Bedrock Mantle. Four of its lines need changes.

> "Keep `CLAUDE_CODE_AUTO_MODE_SERVER` at `0` so that Code sessions never send session details to the provider."

This stops holding when Claude Code's built-in Auto mode safety check ends on February 16, 2027, at 18:00 UTC. Afterward, sessions ask the provider to review actions even when the variable is `0`. A plan that depends on this behavior has to turn off **Allow Auto mode** (`autoModeEnabled`) before that time.

> "Enable **Server-side Auto mode checks** while testing."

Remove the line. With the Mantle provider, that setting has no effect, and instructions about it in "Test Auto mode checks on one device" are skipped. When the test's results table points to a gateway, the thing to inspect is the proxy set with a base URL key, if the deployment has one.

> "Our proxy rejects requests that ask for a review."

In Claude Desktop 19.39161.1 or later, Claude tab sessions in Manual mode ask the provider to review shell commands. A proxy that refuses those requests can make turns in the Claude tab fail, so it should forward every request without modification.

> "Write sign-in instructions for users."

None are needed. At first launch a welcome screen appears, and the user clicks its button to go on. No sign-in prompt ever follows. Re-authentication occurs only when an administrator rotates the bearer token in the managed profile, where `inferenceBedrockBearerToken` holds it.